**Trace: one `Messages.Create` call through three attempts in C#**

Suppose an application awaits `client.Messages.Create(parameters)` on a default `AnthropicClient` from the Anthropic C# SDK, where `parameters` is a `MessageCreateParams`. This hypothetical timeline shows what happens before control returns.

**Attempt 1: 429 Too Many Requests, with a `retry-after` header.** Status 429 is on the SDK's retry list, next to 408 Request Timeout, 409 Conflict, 5xx server errors, connection errors and timeouts. The SDK pauses for the time that `retry-after` gives.

**Attempt 2: a 5xx server error, with no `retry-after`.** This failure qualifies too. Lacking a header to follow, the SDK waits using a short exponential backoff.

**Attempt 3: another 5xx.** The default of two retries is used up, since three attempts in all is the limit. The Claude API returned an error response, so the caller gets `AnthropicApiException`.

Three variations change the outcome:

- *The second response carries `x-should-retry: false`.* That header, whether `true` or `false`, takes priority over the status. No third attempt follows, even though a 5xx is normally retried.
- *The SDK never manages to connect.* The exception is then `AnthropicIOException`. Both types extend `AnthropicException`, the base class of all the SDK's exceptions, so catching the base class covers either one.
- *The application allows more retries.* `MaxRetries` sets the count for the whole client or for one call:

```csharp
AnthropicClient client = new() { MaxRetries = 3 };

// Or, on an existing client, for a single request:
var message = await client
    .WithOptions(options => options with { MaxRetries = 3 })
    .Messages.Create(parameters);
```

With three retries, the original timeline would continue to a fourth attempt.